Key deletion is the AWS KMS action to guard against once a key serves as a customer-managed encryption key (CMEK) for Claude. If the key is deleted, Anthropic can't recover the data it protects. The warning is the same on both products: Claude Platform, where the key is attached to a workspace, and Claude Enterprise, where it's added for the whole organization. Neither product lets you remove the key or replace it with another once it's in use.